**Q: Are polling and fetching history two different APIs in Claude Managed Agents? I'd like a debug dump of a session's events in PHP, and later the same data for reconnects.**

One call covers both needs. `$client->beta->sessions->events->list($session->id)` lists the session's events, and chaining `->pagingEachItem()` lets a `foreach` walk through them one item at a time. A debug dump or polling pass can print each event's type and ID:

```php
foreach ($client->beta->sessions->events->list($session->id)->pagingEachItem() as $event) {
    echo "{$event->type}: {$event->id}\n";
}
```

For a reconnect, keep the loop header and change the body to `$seenEventIds[$event->id] = true;`, so that the live loop can skip events it already has. In that case, open the live stream before you list the history, because the stream delivers only events that occur after it opens.